A developer at a furniture retailer has a router in front of several specialist subagents and wants to move them into one main agent. She has two worries: her test set misses whole kinds of requests, and her first converted subagent might score worse than the original.

Anthropic's single agent loop kit (GitHub repository anthropics/single-agent-loop-kit) covers both cases by handing off to existing Claude Code commands instead of rebuilding them. In step 1, the baseline, where today's system gets scored, it uses `/claude-api build-eval` to build or extend the eval. Later she will fold a subagent, which means turning it into a skill and tools in the main agent. When a fold comes up short in the comparison, the kit uses `/claude-api hillclimb` to tune the skill or the tool description.